A fintech engineer works in Claude Code all day, while the CFO he supports uses Claude. They want the same valuation tooling on both sides. The CFO also hopes to drop a generated model straight into tomorrow's board decision on an acquisition.

The first wish is covered: Anthropic's financial services plugins, the open-source set for financial modeling, equity research, investment banking, private equity and fund administration, work across both Claude and Claude Code. Each of them can use the plugins in the product they already work in.

The second plan needs an extra step. AI-generated financial analysis should always be reviewed by qualified professionals before being used in decision-making. A DCF (discounted cash flow) model built with `/dcf [company]` therefore goes to a qualified reviewer before the board relies on it.